At a drone survey company, an agent summarizes flight logs with a helper script. The script borrows a key from the account that the company's mapping division set up separately, and the developer wants to know what will happen to it.

The agent runs on Claude Managed Agents (beta) in a cloud sandbox with `limited` networking, and `api.anthropic.com` is an allowed host. The script calls the Messages API with a valid key from the company's second Claude organization. The API accepts this call before December 14, 2026. Once the restriction applies, the call fails with a 403 error and this message:

```text
Access restricted by network policy. Contact IT Administrator.
```

The fix is to move the call out of the sandbox before that date. The developer should not swap in an API key or access token from the organization that runs the session.